A promptable offering is a product built on Claude in which people outside your company prompt the model and receive open-ended responses. For a company that has one, only a single route leads to supported Covered Models (models that require data retention) under Legacy zero data retention in its customer-facing product: accepting separate terms. The Verification Portal presents them after the Enterprise Frontier Safeguards (beta) application is approved, once an organization is set to **Customer use**, a setting you can't undo yourself. The company must then give this access only to eligible customers.